**Our support bot runs on Claude Haiku 5.5 and now and then gets `stop_reason` of `refusal`. What are my options for getting an answer from a different model?**

You have two. Client-side fallback is a single setting on the SDK client; it's in beta, and each retry is another request. The alternative is your own retry, where your code detects the refusal and sends the request to a second model.

Server-side fallback, the beta option in which the API retries inside one request, does not work for Claude Haiku 5.5.

Cost planning differs as well. A hand-written retry normally redeems fallback credit to avoid paying for a second cache write, but a refusal from Claude Haiku 5.5 has no fallback credit. Whichever route you choose, the second model writes the answer, and your code should discard any partial output from the refused response.